A survey tool at a public library system needs names and email addresses for everyone currently in its Claude Enterprise organization. An admin has been retyping them into a form each month.

The Compliance API's List organization users endpoint replaces the retyping. It returns one organization's active members, earliest join date first, and requires a Compliance Access Key with `read:compliance_user_data`; without that scope the call returns 403 Forbidden.

```bash
curl --fail-with-body -sS -G \
  "https://api.anthropic.com/v1/compliance/organizations/91012d09-e48b-438e-a489-1bebfd8fa6f9/users" \
  -H "x-api-key: $ANTHROPIC_COMPLIANCE_ACCESS_KEY" \
  -H "anthropic-version: 2026-10-21" \
  --data-urlencode "limit=500"
```

Every record includes `id` (a `user_...` identifier), `full_name`, `email`, `organization_role`, and `created_at`. The path follows `GET /v1/compliance/organizations/{org_uuid}/users` and takes `limit` and `page`. When `has_more` is `true`, pass `next_page` back unchanged as `page`. Removed users do not appear.